**Q: Okay, I've got a function where a model scores an answer. Where does it plug in when I run my test inputs?**

Call it inside the test case runner, right after generating the output. Claude Academy's course on Claude with Google Cloud's Vertex AI shows this in Python, where `run_prompt` produces the output for a test case and `grade_by_model` is the model grader that returns the parsed evaluation:

```python
def run_test_case(test_case):
    output = run_prompt(test_case)

    # Call the model grader
    model_grade = grade_by_model(test_case, output)
    score = model_grade["score"]
    reasoning = model_grade["reasoning"]

    return {
        "output": output,
        "test_case": test_case,
        "score": score,
        "reasoning": reasoning
    }
```

The runner pulls two values from the grade, `"score"` and `"reasoning"`, and returns them in a dictionary together with the output and the test case itself.